"Is one model conversation enough?" asks the developer of a wine club's member chat, who has a single polished exchange about pausing a shipment. Anthropic's customer support agent guide sets a higher floor for a Claude support prompt: at least 4–5 sample "good" interactions, added once the static company and product information is written. Their job is to guide Claude's responses, so each should be representative of the ideal exchange with a customer. Samples may also carry guardrails, which are the limits on what the assistant says, and tool calls. The guide's Python car insurance example, running on Claude Opus 5.6, includes five: a request for a product that is not sold, business hours, two product overviews and a quote request. The wine club developer needs three or four more exchanges, perhaps including one polite refusal.